After moving a podcast-transcript tagger from Claude Haiku 4.5 to Claude Sonnet 5, a developer notices that `input_tokens` in the Messages API `usage` block has gone up, although the prompt and transcripts are unchanged. He starts hunting for duplicated text in his requests.

The difference is expected. A tokenizer is the part of a model that splits text into tokens, the units that calls are billed by. Claude Sonnet 5 and Claude Opus 5 use a newer tokenizer that produces approximately 30% more tokens for the same text than the previous one, which Claude Haiku 4.5 uses.

Token counts collected on Haiku 4.5 therefore understate what the same transcripts come to on Sonnet 5 or Opus 5. Because 30% is approximate, he reads `input_tokens` and `output_tokens` from `usage` on the model he is costing and uses those exact counts.